A bootcamp instructor is preparing a lesson on automated code review and needs a short, ordered workflow to write on the whiteboard, running from a pull request number to a published verdict.

The `review-pr-ci` command in Anthropic's claude-cookbooks repository (`.claude/commands/review-pr-ci.md`), written for CI/automated environments, breaks the job into four steps:

1. Gather PR context, with `gh pr view $ARGUMENTS` and `gh pr diff $ARGUMENTS`, where `$ARGUMENTS` is the pull request number.
2. Review the code changes, using the Task tool with `subagent_type: "code-reviewer"`.
3. Determine the review outcome: APPROVE, REQUEST_CHANGES or COMMENT.
4. Post the review to GitHub with `gh pr review`.

Each step feeds the next one. The diff from step one is passed to the reviewing agent in step two, the findings from step two decide the outcome in step three, and step four publishes that outcome.